A volunteer programmer for a community choir wants the group's Windows rehearsal app to notice when a singer's sound status changes in Zoom and to silence a particular person when needed. The partner-built Zoom plugin's skill for the Zoom Meeting SDK for Windows uses audio to illustrate its controller pattern, which fits his goal. He writes a listener class that derives from `IMeetingAudioCtrlEvent` and overrides `onUserAudioStatusChange`, where his code reacts to audio events. The class must also implement all the other required methods. He registers it on the audio controller with `SetEvent()` and then uses the feature through calls such as `MuteAudio`.

```cpp
class MyAudioListener : public IMeetingAudioCtrlEvent {
    void onUserAudioStatusChange(IList<IUserAudioStatus*>* lst) override {
        // React to audio events
    }
    // ... implement all required methods
};

IMeetingAudioController* audioCtrl = meetingService->GetMeetingAudioController();
audioCtrl->SetEvent(new MyAudioListener());
audioCtrl->MuteAudio(userId, true);
```